**Architecture decision record: where second opinions come from in a refactoring agent**

*Status:* accepted. *Platform:* Claude Managed Agents (beta), multiagent sessions.

*Situation.* Our refactoring agent is a coordinator running in the session's primary thread. It hands individual modules to a roster of subagents, each working in its own thread. The coordinator needs strategic help at three moments inside a turn: choosing how to split the work, recovering when it is stuck, and reviewing the combined change before it finishes.

*Decision.* We enable the advisor, a model that the primary thread can consult mid-turn for exactly that kind of guidance. It is set as the `advisor` member of the agent's `multiagent` block. The roster stays as it is, because an advisor works alongside subagents just as it works on an agent that has none.

*Rejected: adding the advisor to the roster.* An advisor is never an entry in `subagents.predefined_agents` or `workflows.predefined_agents`. One draft proposed listing an agent called `anthropic.advisor` to mark its role. Enabling an advisor reserves that name, so the listing would be refused with a 400.

*Rejected: letting each worker ask the advisor.* Consultation is open to the primary thread alone, and roster agents cannot do it. We removed the line "ask the advisor if unsure" from the worker prompts. A worker with a question sends it to the coordinator, which can then consult the advisor itself.

*Consequences.* The coordinator's `system` prompt must not describe the advisor as a teammate reachable through the delegation tools. The `list_agents` tool does not show it, and `send_to_agent` cannot deliver a message to it. Anyone who checks the configuration by reading `list_agents` output should expect the advisor to be absent even when it is enabled.